**`[agent N: task]` and `[verify N]` blocks**

`[agent N: task]` and `[verify N]` label the parts of the Workflow tool result in the Claude API orchestration-mode example (Anthropic Python SDK, `claude-opus-5-6`). Workflow is the custom tool that runs subtasks as parallel subagents and then verifies them. The first label introduces a subagent's output and repeats its task; the second introduces the verifier's verdict on that output. Numbering starts at 1. Keeping each pair adjacent lets the orchestrator weigh a result together with its check.

```python
joined = "\n\n".join(
    f"""[agent {index + 1}: {task}]
{result}

[verify {index + 1}]
{verdict}"""
    for index, (task, result, verdict) in enumerate(
        zip(subtasks, results, verdicts)
    )
)
```